**Worked example: buying printer ink through Claude Duet**

Suppose an office printer needs ink and the person responsible for it wants Claude Duet to handle the order. A beta feature announced in the Claude changelog on October 21, 2026 applies to this case: Claude Duet can pay with Link, Stripe's digital wallet, for purchases that the user approves. Assume that this user is in the US, has a US payment method, and is on a Pro, Max, or Ultra plan.

The user hasn't connected Link yet, so that comes first. In Claude Duet, the user selects the Plugins icon, chooses Payments, and then chooses Link.

With the wallet connected, the user asks Claude Duet for ink for the office printer. Claude Duet finds the item and asks the user to approve the purchase. The user can give that approval in the Link mobile app or at app.link.com, and what the user approves there is the amount. Claude Duet then pays for the ink.

The work in this example is divided as follows:

| Step | Who does it |
|---|---|
| Connecting Link (Plugins icon, Payments, Link) | The user |
| Asking for the ink | The user |
| Finding the item and requesting approval | Claude Duet |
| Approving the amount in the Link mobile app or at app.link.com | The user |
| Paying after approval | Claude Duet |

According to the Claude changelog, Claude Duet doesn't have access to the user's full card or bank account numbers, even though it is the one that pays for the ink.